**The second model name hiding in a tool definition**

Replacing the main model ID with `claude-fable-5-2` isn't sufficient for every request. Some requests contain another model name, and leaving an older model there triggers a 400 error. Claude Fable 5.2, acting as executor, takes advice from just two models: itself and Claude Mythos 5.2. Update the extra name to `claude-fable-5-2` or `claude-mythos-5-2` in the same change. That name is the `model` setting of the advisor tool, a beta feature.